JetBrains measured user-driven refactoring, meaning code improvements that a developer requests, in its own internal benchmarks. Against a popular frontier LLM, Claude delivered a 59% increase in refactoring success. Success here was the ratio of syntactically correct code generated. Anthropic's JetBrains case study, which reports the result for Claude in Amazon Bedrock, does not identify the Claude model version tested.